**Who's responsible for the files under `/mnt/memory/` on my box, me or Anthropic?**

You are, for as long as the session lasts. A memory store attached to a self-hosted Claude Managed Agents session has two parts. The store itself, with its version history, stays hosted by Anthropic. The working copy is what the SDK worker (`EnvironmentWorker` in Python, TypeScript or Go) downloads to `/mnt/memory/<store-name>/` and syncs on an interval, and that copy is yours. Its file permissions are your responsibility, and so is isolation between sessions that share a filesystem.

The `ant` CLI worker doesn't mount memory stores. Self-hosted sessions on Claude Platform on AWS or on Claude Models on Google Cloud (Anthropic managed) can't use them either.